# Design note: storing file records from the Claude Compliance API

**Goal.** Keep a local copy of what the Get file metadata endpoint (`GET /v1/compliance/apps/chats/files/{claude_file_id}`) returns, in a schema that fits every valid response.

**Fields to cover.** The response consists of `id`, `claude_chat_ids`, `created_at`, `filename`, `md5`, `message_ids`, `mime_type`, `purview_sensitivity_labels` and `size_bytes`.

**Decision 1: link tables for attachments.** A single chat column on the file row would lose data. One file can be referenced by multiple messages and across multiple chats, which is why `claude_chat_ids` (the chats) and `message_ids` (the chat messages) are both arrays of strings. Each array gets its own link table keyed on the file's `id`.

**Decision 2: nullable columns.**

- `filename` is the display name, and it is null if none is set.
- `md5` is null when no stored hash is available.
- `mime_type` may be null for files with no downloadable content, such as code-interpreter outputs.
- `size_bytes` is null when the size is unknown.
- `purview_sensitivity_labels` can also be null.

`created_at`, the file creation timestamp, arrives in date-time format and maps to a timestamp column.

**Decision 3: document what the values describe.** `md5`, `mime_type` and `size_bytes` all refer to the file's preferred downloadable variant. The MIME type is a value like `application/pdf`, and the size is counted in bytes. The hash is lowercase hex and was recorded at upload time, so the column comment should state both its encoding and its timing.